**Process flowcharts in Claude**

Claude can turn a written procedure document into a visual flowchart. Through conversation, Claude and the user map out the decision points in the process, the alternative paths that branch from them, and the volume distributions across those paths. The resulting diagram shows how the system actually works. A team can see a complex process in one view and use it in real time, instead of navigating pages of dense documentation.